At a university law clinic, Professor Lindqvist oversees work that must pass her desk before it leaves the building. She asks whether a privacy tool can reflect supervision rather than a corporate chain of command.

The `cold-start-interview` skill of the privacy-legal plugin, in Anthropic's claude-for-legal GitHub repository, offers a practice setting called "Government / legal aid / clinic." Choosing it routes the interview toward a supervision model. The skill has Claude cover the supervising attorney, the review mechanics for DPIAs (data protection impact assessments) and DSAR (data subject access request) responses, the sign-off chain before external communication, and any restrictions on the user's practice.

These answers feed the escalation matrix that every skill in the plugin uses, so that a clinic's escalations route to the supervising attorney. The setting is recorded as `**Practice setting:**` under `## Who we are` in the practice profile.